**Q: My plugin's skill files tickets through an MCP server. Do I need the live service running to test it?**

No. `claude plugin eval` in Claude Code (v2.1.269 or later) can answer MCP tool calls from mock files. Create one Markdown file for each tool, and its body becomes what the tool returns to Claude. Where you place it sets its reach:

- **Whole suite:** `evals/mocks/<server>/<tool>.md`
- **One case only:** under that case's own `mocks/` directory

For `<server>`, use the name the server has in your plugin's MCP configuration. A `create_issue` tool on a server named `tracker`, for example, is mocked for every case by `evals/mocks/tracker/create_issue.md`. Mock each tool the skill needs, since by default a tool without a mock file isn't available to Claude.